**Claude only created a `.tf` file, so why did the Terraform plugin get suggested?**

Our marketplace entry uses `"filesRead": ["**/*.tf"]`. Going by the name, I believed it fired only when Claude opened an existing file.

The name is narrower than the behavior. In Claude Code's plugin relevance system, which suggests marketplace plugins when a session matches defined signals, `filesRead` also matches files Claude has written or edited this session. It matches the project's auto-loaded `CLAUDE.md` memory files as well. The `manifestDeps` signal, which looks for dependencies in package manifests, extends to those same written, edited and `CLAUDE.md` files.